Activity captured by work integrations is what the tools read when Claude answers questions about a user's own work through this connector, so an account alone is not enough. At least one work integration must be connected as well. These two requirements, an account plus one or more connected integrations, apply to the Find Your Great connector on the Claude marketplace.